# How to split instructions between CLAUDE.md and skills in Claude Code

A project that uses Claude Code has two places for written guidance. The CLAUDE.md file is always loaded into every conversation. A skill is a set of instructions that loads on demand, joining the conversation only once Claude matches a request to it. These steps sort existing guidance between the two.

1. **List what CLAUDE.md currently holds.** Everything in that file is in context for every conversation, whatever the task is.

2. **Keep the always-on instructions in CLAUDE.md.** Three kinds belong there: project-wide standards that always apply, constraints such as "never modify the database schema", and framework preferences and coding style.

3. **Mark the items that matter only some of the time.** Look for task-specific expertise, for knowledge that is relevant only sometimes, and for detailed procedures that would clutter every conversation. A skill is the better home for all three kinds.

4. **Test each marked item against an unrelated task.** Take a pull request (PR) review checklist as the example. While you are writing new code, the checklist has no reason to be in context, so it does not need to load every time.

5. **Move the item into a skill.** As a skill, the PR review checklist activates when you ask Claude for a review and stays out of the conversation otherwise.

The schema constraint gives the opposite result in step 4. It is meant to hold in any conversation about the project, so it stays in the file that Claude Code loads each time.